quote-build, which prices make-to-order jobs in the Claude for Manufacturing plugin, has a defined fallback for a Plant context that holds no machining data. The skill is then without plant setup values, tool-change values and a cell map. It uses a variance threshold of 15%, and prints that figure with the words "default threshold, not plant-set".